Ending the other meeting first is the fix when a host tries to host multiple meetings through the Zoom Meeting SDK for Web and gets `3711` CANT_HOST_CONCURRENT. If the host does not exist, the host account should be verified; that problem carries the name HOST_NOT_FOUND under both `3702` and `3709`. An inactive host has to activate the account after being contacted, a case reported as `3625` HOST_INACTIVE. These host errors are grouped together in the error-code reference of the Zoom plugin, a Claude plugin for Zoom integrations.